A freshly renewed server certificate tells you nothing about how long the certificate authority (CA) behind a Claude Enterprise MCP tunnel has left. To get that date, have an Owner open the tunnel's page from **Organization settings > Tunnels** in claude.ai. The extra step is needed because the daily renewal in the install never examines the CA's expiry.